**Q: If AI makes it cheap to churn out content, doesn't the artistic stuff stop mattering? That's what I figured Anthropic's course would say.**

The Claude Academy course "AI Fluency for creative work" argues the reverse. Production constraints are the baseline costs of making work (Time, Effort, and Resources), and the course observes that as they fall, the dimensions of the Creative Value Lens become more important. Those dimensions are Creative Expression, Human Connection, and Distinctiveness. The reasoning is structural: once baseline output is cheap, a piece is set apart by what it is for and by what makes it specific.